**Q: I assume that once Katana is connected to Claude, anyone on my team can see everything and could even wipe out records by mistake. Is that how it works?**

That is mistaken on both counts, going by the Claude marketplace listing for Katana Cloud Inventory, the inventory management software for product businesses. The listing calls the integration "permission-aware" and explains the term: each user only sees and changes what their Katana permissions allow. A teammate working from Claude is thus held to the access they have in Katana, for viewing as well as for editing. On deletion, the listing's statement is short: "Records can't be deleted." Users can still change records where their Katana permissions allow it.